The Entra token, meaning the access token returned by the `client_credentials` exchange, is what an Anthropic federation rule evaluates for Entra Workload Identity on Azure Kubernetes Service (AKS). The rule does not see the projected Kubernetes token file. Fetch a sample from inside a labeled pod and decode it:

```json
{
  "iss": "https://login.microsoftonline.com/<TENANT_ID>/v2.0",
  "sub": "9f8e7d6c-1a2b-3c4d-5e6f-...",
  "aud": "<APP_ID>",
  "oid": "9f8e7d6c-1a2b-3c4d-5e6f-...",
  "tid": "<TENANT_ID>",
  "azp": "<IDENTITY_CLIENT_ID>",
  "ver": "2.0",
  "exp": 1775527120
}
```

This shape equals the managed identity path's. `sub` and `oid` hold the identity's object ID, and `azp` equals `AZURE_CLIENT_ID`.